# Questions and answers: the Owner-to-engineer handover for an MCP tunnel

These answers apply to MCP tunnels in Claude Enterprise, where an Owner works in claude.ai and an engineer deploys the tunnel stack with Docker Compose.

**What does the engineer receive?**
The Owner passes along the tunnel's ID and domain, plus a connect token and, when one is needed, a setup token. Tokens are sent through the organization's secrets manager.

**How do I recognize the ID and the domain?**
The **Tunnel ID** has the prefix `tnl_`. The **Domain** resembles `abc123.tunnel.anthropic.com`.

**Where does the tunnel come from, and can its name be fixed afterward?**
An Owner clicks **Create tunnel** under **Organization settings > Tunnels**. The name entered there is permanent.

**Is a setup token always part of the handover?**
No. An engineer who uses their own certificates, meaning their own server certificate or their own certificate authority (CA), doesn't need one. Otherwise the Owner uses **Setup tokens > Create setup token** and copies the value, which is shown just once.

**How long does a setup token last, and what can it do?**
It expires after 1 day by default, or after 7 days if the Owner selects that under **Expires in**. The holder has the power to add a CA to the tunnel or revoke one.

**What changes for a second install of the same tunnel?**
The Owner skips tunnel creation and opens the existing tunnel's page. There, the Owner creates a new connect token, which tunnel clients connect with, and names it for that install.

**What if we just want one extra host next to a running Docker Compose install?**
Use the Add a host procedure in place of the full setup. It copies the files from the first host.